**Website SEO Audit: marketplace entry**

Website SEO Audit is a plugin listed in the Claude marketplace, and its maker is Pagespool. The listing lives at claude.com/marketplace/plugins/website-seo-audit. It is filed under two categories, Marketing and Websites. SEO stands for search engine optimization, the practice of improving how a site appears in search results.